A platform engineer is debugging a failed marketplace check and wants to reproduce it on her own machine one stage at a time. She needs the scripts and their order.

A local run of the `validate-plugins` GitHub action in `anthropics/claude-plugins-community` executes seven scripts. It comes after exporting `ACTION_PATH` (set to `.github/actions/validate-plugins`), `VALIDATE_TMP`, `BASE_REF`, `MARKETPLACE_PATH` and `ALLOWED_HOSTS`, and creating the `$VALIDATE_TMP` directory:

```bash
bash $ACTION_PATH/scripts/00-detect-changes.sh
bash $ACTION_PATH/scripts/11-validate-invariants.sh
bash $ACTION_PATH/scripts/20-validate-cli-marketplace.sh
bash $ACTION_PATH/scripts/30-validate-cli-external.sh
bash $ACTION_PATH/scripts/40-validate-cli-local.sh
bash $ACTION_PATH/scripts/41-validate-aux-files.sh
bash $ACTION_PATH/scripts/90-report.sh
```

The numbers match the action's steps. Step 11 applies the policy invariants, step 20 is the canonical schema check, step 30 validates external plugins, step 40 validates changed in-repo plugin folders, and step 41 JSON-parses `.mcp.json`, `.lsp.json` and `hooks/hooks.json`.